**Q: I want to package some instructions as an Agent Skill. Is a skill one file, or do I need a whole project layout?**

In the Agent Skills format, a skill is a directory, and the only thing it must contain is a file named `SKILL.md`, which holds the skill's metadata and instructions. Everything else is optional:

```
skill-name/
├── SKILL.md          # Required: metadata + instructions
├── scripts/          # Optional: executable code
├── references/       # Optional: documentation
├── assets/           # Optional: templates, resources
└── ...               # Any additional files or directories
```

Put executable code in `scripts/`, documentation in `references/`, and templates or other resources in `assets/`. You aren't limited to those three names, because a skill directory may hold any additional files or directories. A folder containing nothing but `SKILL.md` already meets the minimum.